Anthropic's "The Enterprise AI Transformation Guide for Life Sciences" concerns how AI is brought into life sciences organizations. In it, Anthropic states that it has developed an approach for doing this and describes that approach as "proven." The company says the approach came out of working alongside its customers, and that it is "built for the realities of regulated science."